Five minutes is the time a learner can plan for when reaching the last step of Claude Academy's small business course on AI fluency. That figure, shown as "5 min", is the listed length of a 7-question quiz whose passing result adds a completion badge to the learner's account. It belongs to the final course quiz of AI Fluency for Small Businesses.